A platform engineer takes over a Claude Managed Agents agent built by a colleague. She wants her Terraform configuration to report whether two of its built-in tools, `grep` and `read`, are switched on, and under what rules they run.

The `anthropic_beta_agent` data source in the Anthropic Terraform provider, which is in public beta, retrieves an agent by its `agent_id`:

```hcl
data "anthropic_beta_agent" "inherited" {
  agent_id = var.agent_id
}

output "tools" {
  value = data.anthropic_beta_agent.inherited.tools
}
```

She then looks at `tools.agent_toolset_20260401.configs.grep` and `tools.agent_toolset_20260401.configs.read`. Both have the same two attributes. The Boolean `enabled` covers the first question. The nested `permission_policy`, described as the permission policy for tool execution, covers the second. Both attributes are read-only, so she reads them from the data source and does not set them there.